**`anthropic-version`: automatic value and overrides (Anthropic Python SDK)**

`anthropic-version` is sent automatically by the Anthropic Python SDK, set to the Claude API version for the SDK's major version. It can be replaced for all requests with `default_headers` or for one request with `extra_headers`. Warning: overriding default headers might result in incorrect types and other unexpected or undefined behavior in the SDK.

```python
from anthropic import Anthropic

client = Anthropic(
    default_headers={"anthropic-version": "My-Custom-Value"},
)

client.messages.with_raw_response.create(
    max_tokens=1024,
    messages=[{"role": "user", "content": "Hello, Claude"}],
    model="claude-opus-5-6",
    extra_headers={"anthropic-version": "My-Custom-Value"},
)
```